Code that sizes prompts for Claude needs its numbers from the Claude API, specifically from `POST /v1/messages/count_tokens`, which counts accurately against a named Claude model. An OpenAI tokenizer is no substitute for that call. The library to avoid here is `tiktoken`: it belongs to OpenAI, and any figure it produces for Claude input is incorrect.